Choosing a supplier, comparing quotes and creating a purchase order are three tasks that the inventory agent in Anthropic's StockPilot workshop may face. One skill declares that it should be loaded whenever any of the three comes up, because it explains how to rank suppliers and pick one for a SKU, meaning a single product identifier. That skill is `supplier-selection`, and both the triggers and the scope are written in its description.